**Taking Claude Tag out of a Slack channel**

Muting threads and switching to mention-only replies reduce how much Claude Tag says, but Claude remains in the channel. When you want it unable to read or post there at all, remove it. This doesn't require an admin role: every member can do it, provided the Slack admin hasn't restricted the command. Broader measures, up to removing Claude from the entire workspace, belong to admins. For one channel, the command is:

```text
/remove @Claude
```